A data engineer's nightly job asks for today's numbers on Claude add-on usage and gets an error. Last week's stored figures also differ slightly from a fresh pull.

Both symptoms follow from how the `date` parameter works on Get Plugin Usage, `GET /v1/organizations/analytics/plugins`, in the Claude API's beta organization analytics. It selects one UTC day in YYYY-MM-DD format, no earlier than 2026-01-01. Data is typically available with a 1-day lag, though this varies by query, and the error for a too-recent date names the latest available day. Values may also be revised by a few percent over the following days.

```
GET /v1/organizations/analytics/plugins?date=2026-05-11
```

The job can request an earlier day, fall back to the day named in the error, and fetch recent days again to pick up revisions.